**Graders want to see the SVG the model saved and the reasoning behind it, right in the hillclimb transcript view. How do I get both in there?**

Both belong on the `Turn`, the transcript entry in the hillclimb state schema (v2). List the file in `attachments` on the turn where it was produced or consumed, and it renders beneath that turn's content. Put the assistant's extended thinking in `thinking`, which the report shows as a collapsible block:

```json
{
  "role": "assistant",
  "content": "Here is the revenue plot.",
  "thinking": "A line chart suits monthly data.",
  "attachments": [{"kind": "svg", "ref": "out/revenue.svg", "alt": "Monthly revenue"}]
}
```

The `ref` is a path relative to the flow root, a `data:` URI or a URL. Attachments of kind `svg` render inline.